Aisha changes an exported secret key in her shell, yet the background process that holds her MCP connections still has the old value.

That is expected with the MCP Inspector's mcpdo tool (v2). Its daemon, `mcpdod`, starts with the environment of the `mcpdo` command that spawned it. It inherits that shell's variables, including `MCP_INSPECTOR_SECRET_KEY` if set there and its own token in `MCP_INSPECTOR_DAEMON_TOKEN`. It keeps them for its whole lifetime, even after they change in the shell. To pick up the new value, Aisha runs `mcpdo daemon stop`, which closes every connection, then reconnects from the updated shell.

The stdio servers that the daemon starts do not inherit all of this. They receive only a short allowlist (`HOME`, `LOGNAME`, `PATH`, `SHELL`, `TERM`, `USER` on macOS and Linux) plus their configured `env:`, snapshotted from the shell that ran `mcpdo connect`.